Encrypted advice is the thing to plan for when only the advisor gets upgraded in Claude Platform's advisor tool (beta). Code that reads the advice text is affected, because the newer advisor returns what it says in encrypted form. The executor, meaning the model that receives the advice, can stay as it is, since all executor models accept this advisor. The value to place in the advisor tool's `model` field is `claude-fable-5-2`, the ID of Claude Fable 5.2.